**If I reorder `inferenceModels` and put a different model on top, users who already picked one keep their choice, right?**

Mostly not. Claude Desktop v20.12914.0 (2026-12-31) changed this for third-party (3P) deployments. Putting another model first in `inferenceModels` replaces most users' earlier picks, and that includes scheduled tasks that are set to Default model. Users can pick again afterward.

The effect is narrower in two cases. If the new first entry is a newer model of the same family, it replaces only the picks from that family. Projects and Code folders also keep a model that was picked for them, so those don't switch when you reorder the list.